A spend limit that applies to one user is recognizable in the example response of the Claude API's beta Get Spend Limit endpoint (`GET /v1/organizations/spend_limits/{spend_limit_id}`) by this nested object:

```json
{"type": "user", "user_id": "user_01WxYzAbCdEfGhJkMnPqRsTu"}
```

The inner `type` value `"user"` is separate from the top-level `type`, which is `"spend_limit"`. The field that holds the nested object is named `scope`.